Inheriting an old database proxy, Ngozi finds a diagnostic command that works before login. Nobody left on the team remembers whether that was on purpose.

The attack-surface-analysis skill's early reachability audit, part of the Claude Security plugin for Claude Code, does not guess in this situation. It notes that early reachability, meaning code that runs before authentication, before a required state transition, or without victim interaction, is often deliberate and necessary. Items are therefore classified as intended-early or unintended-early from recorded evidence, never by assumption.

Where the evidence is genuinely ambiguous, the skill tells Claude to classify the item as unknown and ask the user. The skill also has Claude pause when ordering diverges from the written definition in a way that looks deliberate, since compatibility with non-conforming peers is common, and the classification hinges on evidence the code does not show.